`MethodNotFoundError` carries JSON-RPC code -32601 in Model Context Protocol (MCP) specification version 2026-07-28. It means that the requested method does not exist or is not available. An MCP server returns it when a client invokes a method that the server does not implement, which covers two cases. In the first, the method is genuinely unknown. In the second, the method is gated behind a server capability that this server did not advertise.